While reviewing a teammate's pull request, Hana, a backend engineer at a travel company, reaches the code that handles Claude Academy course records. Her teammate has left a comment asking how many kinds of actor the code has to cover.

It has to cover one. The records are the Claude API's beta Academy Enrollments, each of which shows a member's progress in one Claude Academy course. Their actor type, `BetaAcademyEnrollmentActor`, has a single variant:

```
BetaAcademyEnrollmentActor = BetaAcademyEnrollmentUserActor
```

A value of type `BetaAcademyEnrollmentActor` is therefore a `BetaAcademyEnrollmentUserActor`, and one branch handles it. Hana points out the contrast with the status type, `BetaAcademyEnrollmentStatus`, which has four variants (enrolled, in progress, completed and withdrawn) and so needs four branches. She replies that the single user-actor case is enough and adds that these are beta types.